A first attempt at a programming problem often needs a second and a third, each one run and then adjusted. That cycle requires somewhere to execute the code, and so do data analysis and file generation. On Claude Platform, these three needs point to the same feature, which supplies a sandboxed (isolated) container where the code runs. Developers working with the Claude API will find it under the name code execution tool.